Not everything an application sends to an agent is a request or a course correction. In Claude Managed Agents (beta), starting and steering a session is the job of `user.*` events such as `user.message`. When the goal is to append context at the system level, a separate outgoing event handles it, and its type string is `system.message`.